# Renewal without refresh tokens

In Claude Managed Agents, an agent can reach an MCP server under its own identity through a workload authorization grant (beta, available by request). The grant is a JWT that Anthropic signs and posts to the operator's OAuth token endpoint, and the endpoint trades it for an access token. Continued access depends on repeating that trade.

## The grant is brief

No grant lives longer than 45 seconds after issue. Anthropic stamps each one with four values:

```json
{
  "iat": 1796745600,
  "nbf": 1796745585,
  "exp": 1796745645,
  "jti": "K7QZ3M2XVBN4WJ5RT6YHCD2PLE"
}
```

`iat` records when the grant was issued, `nbf` the time before which it isn't valid, and `exp` when it expires. Here `exp` falls 45 seconds after `iat`. `jti` is a unique ID, and the server checks that it hasn't already accepted a grant with the same one.

## The access token has its own clock

When the grant passes every check, the server replies with a bearer token whose audience is limited to the request's `resource` value:

```json
{
  "access_token": "eyJhbGciOiJSUzI1NiIs...",
  "token_type": "Bearer",
  "expires_in": 300,
  "scope": "tickets:read"
}
```

The 45-second cap applies to the grant, not to this token. The token's lifetime is what the server reports in `expires_in`, which is 300 in this example. The field must appear in every successful response, since Anthropic relies on it to renew before expiry.

## How renewal happens

The response holds no refresh token, and the server shouldn't issue one. Anthropic renews by signing a new grant and sending it to the token endpoint, where it goes through the same checks as the first.